**A fresh start for thinking after the application summarizes**

With zero thinking blocks in a request, the Claude API's prefix check (the test that content ahead of a thinking block has not changed) has nothing to reject. An application that writes its own summaries for Claude Fable 5.1 can use this property: discard the entire history and send only a single summary message and the user's new turn. The model's earlier thinking does not carry over, so it reasons anew from the shortened conversation. This is one approach to client-side compaction.